Documents, exports and drawings fill several gaps when the Claude for Manufacturing plugin runs against Infor M3. Documents, or a request for the details, provide customer and supplier contacts, which M3's search output lacks. A routing or BOM (bill of materials) export stands in for the routings and BOMs that the M3 server does not expose, the same treatment given to a NetSuite account without routings licensed. The item-ID suffix or the drawing, as the profile's `### ERP scope` directs, yields something missing from M3's item record: the part revision.